At a book publisher, a script can add an Anthropic-published extension made for Claude in Slack, but every company-owned extension is refused, even ones that pass scanning and have no blocking settings.

One organization-wide switch fits this pattern. If the organization has turned skills off in claude.ai, Update Bundle Plugins in the Claude Tag API (beta, Claude Enterprise organizations only) answers an attempt to add a plugin with `400` and `plugin_not_available`. The exception is plugins that Anthropic publishes for Claude Tag, which explains the one that went through.

The check applies to added plugins, those that the Bundle (the configuration attached to Slack channels or workspaces) doesn't hold yet, so existing entries can be sent back. While skills stay off, keep non-exempt additions out of `plugin_ids`; mixing one in makes the whole request store nothing.